Viktor administers Claude for an engineering firm on an Enterprise plan. A manager complains that an outside contractor and one employee both can't open her link to a schedule Claude made in a chat, although External sharing, the setting for sharing outside the organization, is on.

The link came from "Share & copy link," which Team and Enterprise plans use for chat artifacts (legacy artifacts made in a chat). It opens only for users in the organization who are signed in with their Team or Enterprise account. People outside can't open it even with External sharing on, which explains the contractor. For the employee, Viktor checks two things: whether they're signed in with their Enterprise account, and whether the artifact was made in a project, because viewers then also need access to that project.